Ingrid runs the platform group at a publisher and is cautious about letting an automated review change who must sign off. For the first weeks she only wants the review's verdict alongside each pull request, and later she may let it count.

Claude Approvals, available in public beta to Team and Enterprise organizations, supports both stages with its prebuilt classifier `claude/code_review`. This classifier answers `pass` when a Code Review finished with no Important finding open and `fail` when one is open. A policy in `.claude/approvals.yml` can use it in two ways. It can be listed under a rule's `advisory` key, where a classifier runs and decides nothing. It can also be read in any condition, such as:

```yaml
if: "claude/code_review = pass"
```

Ingrid starts by listing `claude/code_review` under `advisory`, then writes the condition once she wants approvals to depend on the result.